Yusuf maintains a popular open-source image library on GitHub. He likes the idea of an automated security review on each pull request, but he worries that a serious bug would be announced to the world before he ships a fix.

His worry is justified. The Claude Security plugin's GitHub Actions job scans pull requests, and in a public repository three of its outputs can expose a vulnerability that is still live: the review it posts, the job summary, and the report artifact.

To keep findings private, Yusuf skips the job and runs the Claude Security plugin inside his own Claude Code session. There he can scan the whole repository or just a pull request's diff, using the models he has access to in Claude Code, and the scan counts toward his usage.